The manager of a small real estate office needs help with his to-do list in GoHighLevel, but he also handles contacts, appointments and invoices there. He wonders whether a plugin named after tasks will leave the rest out of reach.

According to its listing in the Claude marketplace, Task Manager for GoHighLevel reaches well beyond tasks. The listing says: "You get all MakeBox tools for GoHighLevel, not only tasks." It counts more than 700 actions, covering contacts, conversations, calendars, deals, workflows, invoices, emails, social posts and more. For his office, the contact records, calendars and invoices he works with fall within that set of MakeBox tools, alongside the task features the plugin is named for.